**House conventions for a Managed Agents review service (Python)**

**Convention 1: reusable settings go on the agent, per-run settings on the session.** In Claude Managed Agents, `client.beta.agents.create` holds the name, model, system prompt and tools, and runs once during setup. `client.beta.sessions.create` then gets the reference `{"type": "agent", "id": agent.id, "version": agent.version}` along with `environment_id`, `async_tools={"type": "enabled"}`, `title` and `resources`.

```python
agent = client.beta.agents.create(
    name="Code Reviewer",
    model="claude-opus-5-6",
    system="You are a senior code reviewer.",
    tools=[
        {
            "type": "agent_toolset_20260401",
            "default_config": {"permission_policy": {"type": "auto"}},
            "configs": [
                {"name": "web_fetch", "enabled": False},
                {"name": "web_search", "enabled": False},
            ],
        },
        {
            "type": "custom",
            "name": "run_tests",
            "description": "Run the test suite",
            "input_schema": {
                "type": "object",
                "properties": {
                    "test_path": {"type": "string", "description": "Path to test file"}
                },
                "required": ["test_path"],
            },
            "permission_policy": {"type": "auto"},
        },
    ],
)
```

**Convention 2: web tools stay off unless the job needs the web.** The first entry above is the whole built-in toolset declaration: `auto` as the default policy, with `web_fetch` and `web_search` disabled in `configs`.

**Convention 3: our own tools are fully described.** A `custom` entry carries a `name`, a `description`, an `input_schema` with `type`, `properties` and `required`, and a `permission_policy` of its own. `run_tests` requires one string, `test_path`.

**Convention 4: paused calls get a real decision.** Under `auto`, a call can pause for approval. Unattended runs answer `deny`, and no code path answers `allow` to everything.

**Convention 5: listen before speaking.** Enter `client.beta.sessions.events.stream(session_id=session.id)` first and call `client.beta.sessions.events.send` while that stream is live. Events from before the stream opened are not delivered on it, so the reverse order risks missing them.